**Q: When will `/pre-meeting` ask me which saved portfolio to analyze?**

Only when there is a real choice. Under this skill in Anthropic's Claude for Financial Advisors plugin, Claude asks if several saved portfolios are plausible or one predates the review period. It shows each by name and date and asks once whether to analyze one, save a new one from today's holdings, or leave the analytics out. The save option states that Claude can't delete the portfolio afterwards and that picking it is your OK to save. With exactly one current match, Claude says which it is using and asks nothing. With nothing saved, it builds one once you agree to the save.